`drainSeconds`, set under the `gateway` key in `values.yaml`, is the Claude Enterprise MCP tunnel Helm chart's control over the drain period, which is how long a stopping tunnel client gives open calls to end. The default is 60 seconds and the highest allowed value is 300. After editing `gateway.drainSeconds` on a running install, apply the change.